**Q: Our tenant has a list of network hosts in Claude for Government Config. If my organization enters two hosts of its own, they get merged with the tenant's list, right?**

No, your organization's list replaces the tenant's. The network hosts list is a simple value, the kind of setting that is replaced at each level of the Config chain, with the most specific level that set it winning. Most Claude for Government settings work this way, and that includes lists of values such as network hosts.

If your members still need the hosts that the tenant listed, include them in the organization's list alongside your two. Accumulating entries across levels is how collection settings behave, such as connectors and plugins. If a higher level has locked the setting, your organization's value is ignored while the lock is in place.